**Huge monorepo, Claude Code searches time out. What's the limit and how do I raise it?**

Searches run through Claude Code's Glob and Grep tools get 20 seconds by default on most platforms, and 60 seconds on WSL. The environment variable `CLAUDE_CODE_GLOB_TIMEOUT_SECONDS` changes that limit. Although only Glob is in the name, the setting covers Grep searches as well. The value is in seconds, so this gives searches two minutes:

```bash
export CLAUDE_CODE_GLOB_TIMEOUT_SECONDS=120
claude
```

An `export` lasts for that terminal session. To apply it every time `claude` runs, put the variable under the `env` key of a `settings.json` file.